With no automated quality checks at all, a beekeeping advice app on Claude Fable 5.1 has stalled. Its maintainer knows that the app trims old tool results between turns but fears changing anything blind.

The preserved-thinking migration can continue without an eval. Preserved thinking ties each `thinking` block to the `system` prompt, `tools` and messages before it, and an edit to any of them means that the block is rejected or dropped. The number of dropped blocks is itself a measurement, and every fix that removes an edit to the history is safe to propose. The maintainer states prominently in the migration report that no eval exists, then proceeds.

A minimal eval becomes the next step only for three behavior-changing fixes: replacing a compaction scheme, dropping thinking at a boundary, and changing what Claude is told or trusts.